**Q: If I lock the network down in OpenShell's policy file, that also blocks `web_fetch` and MCP calls in the Managed Agents demo, correct?**

No. In the Claude Managed Agents OpenShell demo in anthropics/claude-quickstarts, the policy covers the sandbox and nothing beyond it. `web_fetch`, `web_search`, and MCP servers run on Anthropic's side and never pass through the sandbox, so `policy.yaml` does not govern them.

Within the sandbox, NVIDIA OpenShell, an open source (Apache 2.0) runtime for agents, does three things. It denies file and network access that `policy.yaml` does not allow, it enforces the policy outside the agent's process, and it logs the network decisions it makes.